**Choosing authentication before submitting a connector**

The deciding question for an MCP server headed to Claude's Connectors Directory is what its tools touch. If they handle public data, the server can run with no authentication. There is no approval to wait for in either case, since authentication works with Claude's client without Verified status or a separate sign-off. If the tools act on a user's account, the required method is OAuth 2.0.